A `408` from a Glean search means that the server-side limit set in `timeoutMillis` was exceeded. Getting fewer hits than `pageSize` asked for is permitted behavior. Other controls in the same request body include `disableSpellcheck`, which stops auto-correction of the terms, `maxSnippetSize`, which hints at snippet length in characters, `cursor` for paging, and `requestOptions` for filters. Meaningful results depend on supplying `query`. All of these fields belong to `POST /rest/api/v1/search`, the ranked-retrieval endpoint used by the enterprise-search skill in anthropics/claude-tag-plugins.

```json
{"query": "vacation policy", "pageSize": 5, "requestOptions": {"facetBucketSize": 10}}
```